Five values make up the minimal join configuration in the Zoom plugin's Flutter Video SDK example, part of the anthropics/knowledge-work-plugins repository: a session name, the Video SDK JWT (the session token), a user name, audio options and video options. They are written as `sessionName`, `token`, `userName`, `audioOptions` and `videoOptions`, and all five are passed to `JoinSessionConfig`.

```dart
JoinSessionConfig(
  sessionName: 'my-session',
  token: '<VIDEO_SDK_JWT>',
  userName: 'Mobile User',
  audioOptions: {'connect': true, 'mute': true},
  videoOptions: {'localVideoOn': true},
);
```